Before a leadership meeting, a sales director named Owen asks Claude for one figure showing how many prospects his team "sent out" last week. His data holds contacts added to outreach sequences and contacts pushed into the CRM, and he assumes the two can be summed.

The manager-report skill in the Common Room plugin tells Claude to report sequence sends unless asked otherwise, and never to add sequence numbers and CRM numbers together. A workflow often sends the same contact to several destinations, for example an Outreach sequence plus a Salesforce export, so a combined total can count one person more than once.

Owen therefore gets the sequence figure by default, built from destinations named `addTo…Sequence`. If he asks about CRM records, which come from `exportTo…` and `create…Prospect` destinations, that number stays separate from the sequence figure.